**Q: How can I see how many tokens went through Priority Tier last week? Nothing in the Claude cost report mentions it.**

Query the usage endpoint instead. In the legacy Usage and Cost API for Claude Console organizations, `/v1/organizations/cost_report` leaves out Priority Tier costs because that tier follows a different billing model. `/v1/organizations/usage_report/messages` does track Priority Tier usage: filter or group by `service_tier` and look for the value `priority`.

```bash
curl "https://api.anthropic.com/v1/organizations/usage_report/messages?\
starting_at=2025-01-01T00:00:00Z&\
ending_at=2025-01-08T00:00:00Z&\
service_tiers[]=priority&\
bucket_width=1d" \
  -H "anthropic-version: 2026-10-21" \
  -H "x-api-key: $ANTHROPIC_ADMIN_KEY"
```

Adjust the dates to the week you need. To compare Priority Tier with your other tiers, replace the filter with `group_by[]=service_tier` and read the `priority` rows.